**Highlighting one clause of a long rental agreement**

A property app wants to highlight just the pet clause when a tenant asks about dogs. If the entire agreement was sent to the Claude Messages API as one piece of text, the citation hands back the whole agreement. Sending it clause by clause lets a model such as `claude-opus-5-6` point at the relevant part alone, since boundaries follow the divisions you supply. The technique is to split long material into several logical text blocks within the `search_result` block's `content` array.

```json
"content": [
  { "type": "text", "text": "Rent: Due on the first of each month." },
  { "type": "text", "text": "Pets: One dog or cat is allowed." }
]
```